`kubectl apply` returned without errors, and Grace's teammate calls the firewall work finished. Grace, who audits the cluster, wants evidence that traffic to and from the proxy pod is limited as intended.

The NetworkPolicy for the Claude Code self-hosted Agent Proxy, the proxy that runners and their sessions go through, is verified with three checks once the pod is ready:

1. In the proxy's container, the `API:` line of the `doctor` check passes.
2. A runner pod can connect to the proxy's Service on port 8443, and a pod in another namespace can't.
3. The proxy's container can't connect to the Kubernetes API, to a host in each range that the policy blocks, or to any address of its own node.

If any check fails, Grace fixes the policy and applies it again.